**When Claude Code's built-in guard loads**

The built-in guard in Claude Code limits what an approval from a mod that isn't your organization's can override. It loads by default under any one of three conditions: managed settings are present, a `managed-mcp.json` file is present, or the session's credential is a Team or Enterprise `/login`. The third condition depends on the credential in use. A session running instead on an API key or a long-lived `CLAUDE_CODE_OAUTH_TOKEN` isn't using that login, even when the login is stored.